**Q: My understanding is that Claude Mythos only matters for exotic multi-system flaws, and plain bugs in one file aren't part of the picture. Correct?**

No, Anthropic describes both kinds. Its article of October 6, 2026 says that models like Claude Mythos help piece together code, configuration and live application behavior. That lets organizations catch ordinary single-file bugs as well as the cross-system vulnerabilities that appear only when components interact. Anthropic also reported that security teams at Comcast and Booz Allen used Claude Mythos-class models through Project Glasswing, its limited access program for defenders of critical infrastructure, to find, validate and fix vulnerabilities that their existing scanners had missed.